`adapter.load(path)` takes a path and returns a dict, and that signature is everything the Claude API skill's hillclimb report tooling asks of an adapter, the component that reads eval run data. The need to write one arises when the data is not laid out like `.claude/hillclimb/<flow>/`. The custom function reads whatever files exist and returns a dict matching the hillclimb state schema (v2). That dict then goes directly to `render.render(state)`, and `build-report.mjs` shows the one-liner for the call.